Last quarter, a vendor-management lawyer at a grocery chain received review notes that said little more than "tighten this clause," and a colleague's heavy-handed edits then stalled talks for weeks. He wants proposed changes that avoid both problems.

Two of the redline best practices in the `/review-contract` skill address exactly this. The skill is part of the Legal plugin in Anthropic's knowledge-work-plugins repository, and a redline is a proposed change to contract text. The first practice, "Be specific," tells Claude to provide exact language rather than vague guidance, so that the redline is ready to insert. The second, "Be balanced," tells Claude to propose language that is firm on critical points but commercially reasonable. The skill gives its reason plainly: "Overly aggressive redlines slow negotiations." Because the plugin assists with legal workflows without giving legal advice, qualified legal professionals should review the language before it is relied upon.